# Troubleshooting: a Claude Code mod's toast never shows up

**Symptom.** A Claude Code mod calls `$.ui.toast` to raise a short notification in an interactive terminal session, and you see nothing.

**Confirm that the call ran.** Start the session with `claude --debug` and search the debug log for the mod's name with the toast's text:

```text
$.ui.toast (first-mod): build finished
```

When no such line exists, look for one that gives Claude Code's reason for refusing the call:

```text
first-mod: $.ui.toast dropped: timeoutMs is a whole number of ms, 1 to 60000
```

**If the call ran, check these causes.**

- *A pane is holding toasts.* The pane now showing was opened with `holdToasts`, by your mod or a different one. Closing the pane ends the hold. For a pane of your own that should stay open, take `holdToasts` out of its `$.ui.open` call and open the pane again.
- *You looked in the wrong place.* The classic renderer doesn't use a box at the top right. It prints one line at the right under the prompt, beginning with the mod's name.
- *A newer toast displaced it.* In the classic renderer, a later toast from your mod can replace an earlier one. The earlier toast's extra log line ends `gave way, cut short` if it was on screen, or `gave way, unseen` if it never appeared.
- *It expired undrawn.* Fullscreen rendering draws no more than three toasts at once, so a toast's time can run out first. Its extra log line ends `left the stack, never drawn`.

For the last two causes, combine the messages into a single toast.

**On older releases.** Before v2.1.290, Claude Code dropped any toast raised within two seconds of the last one it showed for that mod, and logged `within 2000ms of the last; dropped`.